A procurement analyst at a logistics company found an Anthropic announcement from July 10, 2024, about training a custom Claude model on company examples. It described a preview, and his manager asked whether the feature had ever moved past that stage. It had. Anthropic added an update to the same announcement, dated November 1, 2024, which reads: "Fine-tuning Claude 3 Haiku in Amazon Bedrock is generally available." Fine-tuning here means creating a customized version of Claude 3 Haiku from a customer's own training data. The analyst could therefore report two dates. On July 10, 2024, the feature opened in preview, with access requested through an AWS account team or a support ticket. By the November 1, 2024 update, it had reached general availability in Amazon Bedrock.